A senior analyst is coaching an intern whose first company report is short, one-sided and full of lines that could describe any business. He looks for written criteria to show what good work requires.

Task 1 (Company Research) of the initiating-coverage skill, in the equity-research plugin of Anthropic's financial-services GitHub repository, has quality standards he can borrow.

For content depth, each section must meet its minimum word count. Analysis should be substantive, not just descriptive. It should use specific examples and quantitative data, cite sources throughout, and maintain objectivity and balance.

For writing quality, the standards call for a professional, analytical tone, leading with key insights, and avoiding generic statements. They also ask for concrete examples, data and proper citations throughout.

The intern's three faults each break a rule: the minimum length, the balance requirement, and the instruction against generic statements.